Five operations deal with tasks themselves, and three each deal with assignees, collaborators and comments, which adds up to 14 operations. Those four groups are the tags Tasks, Assignee, Collaborator and Comment, and their operations share 8 path templates between them. These counts describe the Zoom Tasks API as inventoried in `skills/rest-api/references/tasks.md`, a file of the partner-built Zoom plugin for Claude in the anthropics/knowledge-work-plugins repository.